Mei's unattended repair job is open-ended: Claude runs the tests, then fixes whatever broke. She keeps lengthening a list of pre-approved commands, and each run seems to need one she didn't predict.

Auto mode in Claude Code removes the list. A classifier model reviews the tool calls, so nothing has to be named beforehand. For a non-interactive `claude -p` run, she passes a flag:

```bash
claude -p "Run the test suite and fix any failures" --permission-mode auto
```

The Agent SDK has a permission mode option. In TypeScript:

```typescript
const options = {
  permissionMode: "auto"
};
```

In Python:

```python
from claude_agent_sdk import ClaudeAgentOptions

options = ClaudeAgentOptions(permission_mode="auto")
```

Auto mode requires a supported model, and an organization can turn it off. If it isn't available to the session, Claude Code starts in Manual mode, where these runs deny calls that need approval unless an allow rule, hook, `canUseTool` callback, or `--permission-prompt-tool` approves them.